A p99 figure describes the slowest 1 in 100 requests, and its reliability depends on how many tasks were timed. For a Claude workload tested over a few dozen tasks, the number is only a hint. If a developer selects p99 in `/claude-api latency-optimize` anyway, the workflow uses that choice and says plainly what the data can and can't show.